**Tried a Claude Tag channel rule with pattern `*` to send all Slack channels to one environment. Can't pick it. Why?**

A channel rule can take an environment only if its name pattern has at least one character that isn't a wildcard, and `*` has none. To cover every channel that no rule or setting of its own covers, set the environment on the workspace or on the **Slack** page, which spans all connected workspaces.

If a pattern like `inc-*` still won't let you choose, check the other requirements. The environment must be self-hosted and open to every member of your organization, and the rule needs at least one bundle. You also have to be an Owner of your Claude organization to set or change it.